An estate platform's balance sheet records how assets are held on file, which is not the same as what the estate plan wants. For that reason its values may appear only as "actual" data, where they substitute for the custodian, alongside the Step 4 account output; each keeps the form its system returned and carries that system's name. The plan structure from Step 2 alone supplies the "intended" side. Anthropic's estate-and-tax-brief skill, in the Claude for Financial Advisors plugin, divides its inputs this way when handing them to the titling-compare subagent.